Whether a suggested security fix lands in your code is your decision, because patches are never applied automatically. You have two routes once you decide: have Claude apply the patch and open a pull request, or run the apply step from a shell at the repository root. The Claude Security plugin for Claude Code leaves the material in the report's `patches/` folder, where finding `F1`, for instance, has `F1.patch` and its explanatory note `F1.md`.